You message your Telegram bot or DM your Discord bot to pair it with Claude Code, and nothing comes back. Normally the bot replies with a pairing code for the channel, the research preview plugin that forwards messages into your open session. When it stays silent, make sure Claude Code is running with `--channels`: `claude --channels plugin:discord@claude-plugins-official` for Discord, or `claude --channels plugin:telegram@claude-plugins-official` for Telegram.